Enterprise Frontier Safeguards (EFS, beta on Claude Platform) comes with a warning for companies that have a Business Associate Agreement (BAA) and Legacy Zero Data Retention (ZDR). Their current organization might already hold protected health information (PHI), so it must not receive the no-PHI record, which is Anthropic's record that an organization doesn't process PHI. Three actions are to be avoided: answering **No** to that organization's PHI question in the Verification Portal, linking it from another organization, and requesting the record.